**My plan for rotating the Inference hooks signing secret: click rotate, then update our server sometime that week while the old key still works. OK?**

No, that plan counts on a grace period that doesn't exist. In Inference hooks for Claude Enterprise, **Rotate secret** is an immediate cutover. There is no overlap period, and Anthropic never signs a request with both the old and new secrets, so your AI security server needs the new secret right away.

The old secret doesn't vanish from traffic at the same instant, though. Requests signed with the previous secret can keep arriving briefly after rotation, and your server's signature verification has to handle that switchover.